**Q: Do I have to pick between read and write billing scopes in Zoom's classic OAuth model to manage sub account plans?**

There is no such choice to make. The Billing category in the classic scopes reference of the Zoom plugin (in Anthropic's knowledge-work-plugins repository) holds a single scope, `billing:master`, described as "View and manage sub account's billing info".

Its plan-related APIs include "Subscribe an account to a plan" and "Subscribe subaccount to an additional plan" for adding plans, "Update a base plan" and "Update an account's additional plan" for changing them, and "Cancel a base plan" and "Cancel additional plans" for ending them. For viewing, the scope lists "Get account plan information" and "Get plan usage".